**Say my history has thinking in turns 1 through 5. Can I remove just turn 3's, and maybe restore it later?**

Neither step works on Claude models with preserved thinking, such as Claude Opus 5.6 or Claude Mythos 5.2. Every thinking block records which block it was produced after, so pulling out turn 3's leaves a gap that invalidates the blocks in turns 4 and 5.

Three patterns are allowed: omit the oldest blocks (turns 1 and 2, say), omit the newest (turns 4 and 5), or omit all of them. Whatever you leave out is reasoning that Claude no longer has. The choice is also one-way, because a block that has been taken out of the conversation must stay out of later Claude API requests.